**Q: Someone told me Driller Design Co.'s "daily briefing" is a Slack message Claude sends at the end of the day. Is that it?**

Not quite: it is a morning email. Garrett French, owner of Driller Design Co. in Tulsa, Oklahoma, described it during the first leg of Anthropic's Claude SMB Tour. According to French, at 6:00 am every morning Claude looks through the company's CRM (its customer relationship management system), gathers all the to-do list items, prioritizes them, and sends out an email saying what needs to be done that day and what the biggest priorities are. "We call it the daily briefing," he said.